**Choosing between a side question and a subagent in Claude Code**

The choice depends on whether the answer is already in the session. Finding out something new takes tools, so that job belongs to a subagent, which begins with only the prompt handed to it. When the work should begin from a copy of the present conversation, the fitting option is a fork. Recalling what Claude has already learned needs no tools, only a view of the whole conversation or of the subagent transcript currently open, and Claude Code provides that through `/btw`.